**I've always trusted "last event wins" with webhooks. Does that hold for Claude's user profile enforcement events?**

It doesn't. These events might arrive late or out of order, so the last one received may not describe the latest change. Treat each event as a prompt to call `GET /v1/user_profiles/{id}` with `data.id`, then act on the profile's current state.

That read is dependable because Anthropic sends an event only after the profile shows the change. What you retrieve reflects that change or a later one. After `user_profile.enforcement_action_resolved`, the ended restriction or ban is already gone from `enforcement_actions`, the list of open actions.

The events belong to organization webhooks (beta on the Claude API, header `webhooks-2026-10-07`), and Anthropic doesn't send them because delivery isn't live.